To check the functions his Model Context Protocol (MCP) server exposes, Yusuf, a freelance Python developer, keeps a throwaway script full of hard-coded arguments. Each new test value means editing the script and running it again.

The Tools section of the MCP Inspector replaces that script, and it is where most debugging time in the Inspector goes. The Inspector is a browser-based tester built into the Python MCP SDK and started with `mcp dev mcp_server.py`. When Yusuf selects a tool from the list, the Inspector shows that tool's details and provides input fields; version 1 puts these in the right panel. A `read_doc_contents` tool, for example, gets a `doc_id` field. He types a value and runs the tool. In version 2, which `mcp dev` now launches and which needs Node.js 22.19 or later, the run button reads "Execute Tool".